**Q: When listing Zoom meetings, does `type=upcoming` just mean every meeting in the future?**

Not according to the meeting-lifecycle example in the partner-built Zoom plugin for Claude. It describes `upcoming` as meetings within the next 30 days. The value it describes as future meetings is `scheduled`. The example gives three values for the `type` parameter of Zoom's list-meetings endpoint:

| Value | What it lists |
|---|---|
| `scheduled` | Future meetings |
| `live` | Currently active meetings |
| `upcoming` | Meetings within the next 30 days |

The value goes in the query string, as in `https://api.zoom.us/v2/users/me/meetings?type=scheduled&page_size=30`. Swap in `live` to see what is running right now, or `upcoming` for the 30-day window.